Mei maintains a nightly job that runs Claude Code with `--print` and parses the JSON it returns. After moving to a newer version, her parser started reading the wrong places in the output.

The cause is a breaking change in Claude Code 0.2.117: `--print` JSON output now returns nested message objects. Anthropic made the change for forward compatibility, since new metadata fields were being introduced, so Mei updates her parser to read into the nested messages.

While reviewing that release she noticed three additions. It introduced the `settings.cleanupPeriodDays` setting, the `CLAUDE_CODE_API_KEY_HELPER_TTL_MS` environment variable, and a debug mode, started like this:

```bash
claude --debug
```